**Batch actions and the timing of human approval**

In Claude's browser use tool (`browser_toolset_20260801`), a batch action is a single turn that contains several member calls. Batches determine where human confirmation has to sit: in your executor, ahead of each individual call, because one turn can carry more than one action. Confirmation is meant for consequential actions and for anything requiring affirmative consent, which includes purchasing, modifying accounts, messaging, and accepting terms.